**Adding context back to a bare Claude Code run**

A Claude Code run started with `--bare` skips auto-discovery and has tools for Bash, reading files, and editing files. The context that it needs is passed explicitly. For MCP servers, use `--mcp-config <file-or-json>`. Custom agents come in through `--agents <file-or-json>`, and settings through `--settings <file-or-json>`. A plugin loads from a path with `--plugin-dir <path>` or from a URL with `--plugin-url <url>`. Extra system prompt text goes in with `--append-system-prompt` or `--append-system-prompt-file`. Hooks are the exception: passing them in settings or a plugin doesn't make them run.